**Q: Moving some Claude docs samples from my signed-in terminal onto a server that has only an API key. Which ones need changes?**

Set `ANTHROPIC_API_KEY` to the Developer API key first. SDK samples, CLI samples and cURL samples that send `x-api-key` already read that variable.

The cURL samples built on CLI sign-in need one edit. They send:

```
Authorization: Bearer $(ant auth print-credentials --access-token)
```

Replace it with:

```
Authorization: Bearer $ANTHROPIC_API_KEY
```

Check the key's scope as well. When it is scoped to the organization, every Claude API sample, including those that otherwise run unchanged, must name a workspace in the `anthropic-workspace-id` header. A key scoped to one workspace can leave that header out.